Friday afternoon is cleanup time for Wen, a listing agent. One seller has agreed to drop the asking price, another house has just gone under contract, and a sale that Wen shelved in the spring has come back to life. His TurboOffice records show none of this yet.

All three updates fall to the deal skill in the Turbooffice plugin for Claude, which handles the deal itself, its clients or its photos. The skill changes a listing's list price, which settles the first item. It moves a deal between stages, including under contract, which settles the second. It also archives a deal or takes it out of the archive, so the shelved sale can be brought back. Wen can ask Claude for each of the changes.